Apartment managers using a maintenance tracker need each monthly Word summary on the server's disk so a mailer can attach it. The developer has code that pulls an ID from Claude's reply, and nothing yet that turns the ID into a saved document.

The Files API does that for files generated by an Agent Skill, here the pre-built Word Skill (`docx`). In the Python SDK, `client.files.download(file_id=file_id)` downloads the file, and the returned object's `write_to_file(output_path)` method saves it:

```python
import tempfile
from pathlib import Path

file_id = None
for block in response.content:
    if block.type == "bash_code_execution_tool_result":
        if block.content.type == "bash_code_execution_result":
            for output in block.content.content:
                file_id = output.file_id

if file_id:
    output_path = Path(tempfile.gettempdir()) / "maintenance_summary.docx"
    file_content = client.files.download(file_id=file_id)
    file_content.write_to_file(output_path)
```

Here `response` is the Messages API response. Because `file_id` starts as `None`, the `if file_id:` guard skips the download when the loop found no file.